# Code review: an `add_item` app tool for an MCP App

This TypeScript excerpt registers an app tool, a tool that runs in an MCP App's view so that Claude can change what the view shows. It uses `app.registerTool` from `@modelcontextprotocol/ext-apps` 1.7.0 or later, with zod 4.2 or later.

```ts
const listName = document.title;

app.registerTool(
  "add_item",
  {
    title: "Add item",
    description: "List tool.\nAdds an item to " + listName + ".",
    inputSchema: z.object({ name: z.string().describe("The item to add") })
  },
  async ({ name }) => {
    if (name === "") throw new Error("Send a non-empty name.");
    const item = document.createElement("li");
    item.textContent = name;
    document.querySelector("#items")?.append(item);
    return { content: [{ type: "text", text: "Added " + name + "." }] };
  }
);
```

**The first line says too little.** When Claude lists a view's tools, it gets each name plus the first line of the description, up to 200 characters. The remainder arrives only when Claude looks up that tool. Replace "List tool." with "Add an item to the shopping list that is open in this view."

**The description varies.** A saved approval choice such as **Always allow** belongs to the tool as defined. Claude can ask again after a change to the name, title, description, or input schema, or to the server tool that opens the view. Move `listName` into the result.

**The thrown message may be lost.** Throwing an error or returning `isError: true` reports a failure, but the error result Claude receives might not include your message. An empty name is fixable, so return a normal result:

```ts
return { content: [{ type: "text", text: "Nothing was added. Send a non-empty name." }] };
```

**Keep the text block.** Claude reads `text` blocks in `content`. It reads `structuredContent`, as JSON, only when `content` gives it no text at all. Another block type, such as an image, also yields text for Claude, which then skips `structuredContent`.